Warnings have piled up on a small game studio's GitHub projects, and the technical lead has set aside an afternoon to go through them. Some came from automated scans of the code, and others are alerts that nobody has read yet. She would prefer to look at them from her development environment, next to the code itself.

Alongside its repository and pull request functions, the GitHub plugin for Claude Code provides security features. Its marketplace listing gives two examples: examining code scanning findings and reviewing Dependabot alerts. Both are available from Claude Code because the plugin connects it directly to GitHub's platform through the official GitHub MCP server. The lead connects her GitHub account and then asks about the findings and the alerts in natural language, while the plugin makes the API calls automatically.